**An empty dictionary stands in for an unusable journal**

If the saved-results file is missing, unreadable or malformed, Anthropic's Python orchestration mode example for the Claude API behaves as though nothing had been recorded, and subagents simply run. Trouble in the other direction is harmless to the result as well: a save that raises `OSError` logs "[journal] write failed" to stderr, and the caller still receives the computed output. The write side is handled inside `journaled`, while the fallback to `{}` belongs to `_load_journal`:

```python
def _load_journal() -> dict:
    try:
        with open(JOURNAL_PATH) as file:
            return json.load(file) or {}
    except (OSError, json.JSONDecodeError):
        return {}
```